Priya has just taken over her company's Claude API account from a colleague who left only a short handover note. She wants to see how the organization is set up by asking the API directly, starting with whether the Compliance API was ever switched on.

The call she needs is Get Compliance Settings, one of the beta organization endpoints of the Claude API. It retrieves the Compliance Settings of her organization:

```
GET /v1/organizations/compliance_settings
```

The response is a `BetaComplianceSettings` object. Its `state` field reflects whether the Compliance API is enabled, with a `type` of `"enabled"` or `"disabled"`. If Priya's organization has a parent organization, the state she reads is inherited from the parent's configuration, or is `enabled` if the Compliance API is on for her organization by itself.